A tooling lead at a travel booking company set a version floor for Claude Code a while ago and hasn't touched it since. Now she notices an engineer running a brand-new build that her team never evaluated, while others sit at the old floor.

Her managed settings, the policy that administrators own, contain this line:

```json
{
  "requiredMinimumVersion": "2.1.309"
}
```

`requiredMinimumVersion` makes Claude Code refuse to start below the floor, but newer versions still start. To keep engineers on versions the organization has assessed, she also needs to set `requiredMaximumVersion`.

The floor itself should move as well. Later releases have fixed further gaps in how managed settings are enforced, so she should raise `requiredMinimumVersion` as the organization approves newer builds. The minimum key works only on the early June 2026 build that introduced it and on later ones.